Go-to-market employees at Anthropic can run a first check on their own content before Legal performs the final review. To do so, they paste the draft into a Claude Project, where Claude examines it with a skill holding the legal team's review framework and historical guidance. This workflow, which Anthropic's legal team built, is called the Marketing Material Self-Review Tool.